# Review Checklist: Joining a Zoom Video SDK Web Session

These questions check web code against the session join pattern in the video-sdk skill of the partner-built Zoom plugin, published in the anthropics/knowledge-work-plugins GitHub repository.

**Can the SDK load?** The plugin's CDN example, which loads the SDK through a script tag, cautions that source.zoom.us may be blocked by some environments and ad blockers. Its advice is to allowlist the domain or use a permitted fallback strategy, and the example itself uses the path `js/zoom-video-sdk.min.js`.

**Are the calls in order?** The pattern gives the lifecycle as `createClient() → init() → join() → getMediaStream()`.

**In React, is the join guarded?** The example's join effect begins with this line, where `client` and `isJoined` are component state:

```typescript
if (!client || isJoined) return;
```

Past the guard, the effect awaits `client.join(topic, signature, userName)`, puts the result of `client.getMediaStream()` into state and sets `isJoined` to true.

**Is participant video handled through events?** The pattern describes these apps as event-driven and calls for event listeners. In the React example, a `peer-video-state-change` handler receives `{ action, userId }`. When `action === 'Start'`, it calls `stream.attachVideo(userId, VideoQuality.Video_360P)` and appends the resulting element to a container ref; in every other case it calls `stream.detachVideo(userId)`.

**Is the listener added and removed at the right times?** The example calls `client.on` once both the client and the stream are available, and calls `client.off` with the same handler in the effect's cleanup.

**Does a late joiner see existing video?** For a mid-session join, the app has to render existing participants' videos manually.

**Are join failures handled?** Graceful handling of join errors is the last of the pattern's key points.